Planning migrations off soon-to-retire models on the Claude API involves one known deadline and one unknown one. The known deadline is Jan 22, 2027, when Claude Opus 4.5 retires. The other belongs to `claude-mythos-preview`, the alias-less ID of Claude Mythos Preview, which is deprecated with its date yet to be announced. Teams on Microsoft Foundry, Claude Platform on AWS or Anthropic-managed Google Cloud share this timeline. Teams on Amazon Bedrock or Google-managed Google Cloud do not, since those platforms choose their own dates.